A freelance translator named Inês has been offered a single job by a Paris agency she has never heard of. She would like to look the agency up once, and she has no wish to pay a subscription or create another login for one check.

Contract-Factory — Sociétés & SIREN, a plugin on the Claude marketplace, fits her conditions. Its listing says that it gives free access to official data on French companies, taken from the National Business Register (RNE), and states in English: "No sign-up, no account required." The French version makes the same promise: "Aucune inscription, aucun compte requis." These terms are the listing's own claims about the plugin, which Contract-Factory provides. Inês can choose "Add to Claude" on the plugin's page and then search for the agency by its name.